# Questions About Stale Deals and Logged Activity in crm-autopilot

*How does the skill spot a stale Salesforce deal?*
The `crm-autopilot` skill, from Anthropic's small-business plugin, relies on the Opportunity field `LastActivityDate`. It uses `IsClosed` as the filter for the open pipeline.

*What sets `LastActivityDate`?*
Completed Tasks and Events set it, and those are the two objects the skill uses to log activity.

*How are calls, emails and meetings recorded?*
A call becomes a `Task` holding `Subject`, `Description`, `ActivityDate`, `Status` = Completed, `TaskSubtype` = Call, `WhoId` (the contact or lead) and `WhatId` (the opportunity). `Description` carries the summary and never the transcript, and `ActivityDate` is the real date. An email differs only in `TaskSubtype` = Email. A meeting becomes an `Event` with `Subject`, `Description`, `StartDateTime`, `EndDateTime`, `WhoId` and `WhatId`, using the real start and end times.

*What does a null `LastActivityDate` mean?*
No activity has ever been logged on that record. The skill tells Claude to treat it as the quietest deal and not to read it as "no data".

*What else is checked on an Opportunity?*
`CloseDate` is flagged when it lies in the past on an open opportunity. `Amount` is flagged when a recent email or meeting implies a change. Discrepancies in `StageName` are flagged, but that field is read-only during cleanup and never changed. `NextStep` is read, with updates proposed during cleanup. The deal's owner, `OwnerId` resolved to `Owner.Name`, is shown and never changed.

*How is an email or meeting tied to a deal?*
The Opportunity's `Name` is fuzzy-matched against the email subject or the meeting title, and it is shown to the owner.